**Readiness review for an agent deployment**

Use these checks, drawn from Anthropic's "Zero Trust for AI Agents" guide, to decide where an agent deployment needs more work.

**Check 1: Can you trace an action to its cause?** The guide calls this decision explainability: following any agent action back to the input that triggered it and explaining why the agent chose that response. If you operate in a regulated industry handling financial, health or personal data, the guide says this capability is not optional. It is what enables compliance demonstration, incident investigation and customer trust.

**Check 2: Have you defined how much behavioral change is acceptable?** If not, set acceptable variance thresholds and flag deviations for review. Rule-based detection can miss subtle compromises, and the guide gives two examples: gradual drift caused by memory poisoning (the corruption of an agent's stored context) and slow-acting supply chain attacks. Continuous behavioral monitoring catches these.

**Check 3: Do you know the server-side retention period?** In its discussion of agent memory, the guide gives the default for enterprise deployments as 30 days.

**Check 4: Would a rogue agent be noticed in time?** The guide asks security teams whether they would know within an hour if an agent went rogue.

**Check 5: Can people step away?** Its second question is whether the team can take time off without worrying that agent misbehavior will go undetected.

**Reading the result.** Checks 4 and 5 are the guide's own test questions. When a team is uncertain about the answers, the guide says its foundational controls need more work.